The Claude Console can show no Claude Code data even with **Allow Claude Code metrics logging** turned on, because a session that has opted out of telemetry doesn't report its usage. The opt-out may sit in the organization's managed settings or in a developer's environment or settings files. To get those sessions reporting, find and unset whichever of these variables is present:

- `CLAUDE_CODE_DISABLE_NONESSENTIAL_TRAFFIC`
- `DO_NOT_TRACK`
- `DISABLE_TELEMETRY`